An online-course company runs many services in one Kubernetes cluster. The developer who connected Claude to the course-catalog server wants those connecting pods to open outbound connections only where needed, and has started hand-writing a restriction for them.

The Helm chart for the MCP tunnel stack in Claude Enterprise already offers this as its egress policy. To limit the tunnel pods' egress, meaning their outbound traffic, the developer sets `networkPolicy.egress.enabled: true` in `values.yaml` and applies the change:

```yaml
networkPolicy:
  egress:
    enabled: true
```

One condition decides whether this does anything. The policy takes effect only if the cluster's network plugin enforces NetworkPolicy, the Kubernetes resource for traffic rules, so the developer should confirm that support. The MCP servers that the pods may reach are controlled by `networkPolicy.egress.mcpServers`, which, when empty, allows all pods in the release's namespace.